The platform engineer for a grocery chain's internal pricing tool has registered an encryption key from Google Cloud KMS. She wants the workspace's data encrypted with it and assumes she can detach the key later if it causes trouble.

Attaching a customer-managed key is permanent, so she can't count on that. With Enterprise Frontier Safeguards (EFS, in beta) on Claude Models on Google Cloud (Anthropic managed), the key is chosen under **Encryption key**, either while creating the workspace or on the Data retention page before the single save that turns on EFS. She should read the limitations of customer-managed keys before she saves or creates the workspace.

The step is optional. If she selects no key, the workspace uses an Anthropic-managed one.